**`ANTHROPIC_IDENTITY_TOKEN_FILE` is reread at every exchange**

`ANTHROPIC_IDENTITY_TOKEN_FILE` points the `ant` CLI to the file that holds the Okta token for Workload Identity Federation (WIF). Each time the CLI exchanges an identity token for a Claude API access token, it reads that file again, so whatever the file contains at that moment is what gets used. For long-running shells, refresh the file on a timer with a new token from Okta.